**`workspace_arn` and `application_token` in the EFS link request**

`workspace_arn` and `application_token` form the body of the beta request that links an Amazon Bedrock project to an Enterprise Frontier Safeguards (EFS) user profile. `workspace_arn` is the project's ARN, exactly as AWS returned it, and `application_token` is the project's token from AWS. The credential must belong to an Organization Admin. Success returns an ID starting with `bewo_`.

```text
POST /v1/user_profiles/{profile_id}/providers/aws/bedrock_workspaces
anthropic-beta: user-profiles-bedrock-workspaces-2026-10-21

{
  "workspace_arn": "arn:aws:bedrock:us-east-1:123456789012:project/proj_abc123def456",
  "application_token": "<application token>"
}
```